**Q: I'm new to administering Claude for Work and people keep asking me what Anthropic actually does with the ratings they send. What should I tell them?**

Anthropic names four uses for feedback from its commercial products, such as ratings sent with the thumbs up/down button. As permitted under applicable laws, Anthropic may use the feedback to:

1. analyze the effectiveness of its services
2. conduct research
3. study user behavior
4. train its AI models

The fourth use deserves a mention to your colleagues, because by default Anthropic does not train on inputs or outputs from commercial products like Claude for Work, and explicitly reported feedback is an exception. You can add that Anthropic de-links feedback from user and customer IDs before using it.